Samir is the only developer on a tutoring marketplace, and he does most of his programming with a coding agent. He has just signed up for a notification service and faces three questions at once: how to link it to his agent, which notification flows to create, and how his app should fire them.

With Knock as the service, the `knock-setup` skill covers all three. It is part of the Knock plugin in the Claude plugin marketplace. The skill connects Knock to the user's coding agent, discovers and builds notification workflows, and recommends how to trigger those workflows from the user's application. The listing words the last step as a recommendation, so on triggering, Samir can expect advice on how his application should start each workflow. To use `knock-setup`, he adds the Knock plugin with the "Add to Claude" link on its listing.